**Quick check on Anthropic's Pitch Agent managed-agent template: three workers, and only one of them gets the Write tool. Right?**

Yes. The Pitch Agent template in the anthropics/financial-services repository has three leaf workers, which are the agents that its work is divided among: `researcher`, `modeler` and `deck-writer`. Exactly one of them holds `Write`, and that is `deck-writer`, which the template's README labels the Write-holder.

The other two go without it. `researcher` is given `Read` and `Grep`, and `modeler` is given `Read` and sandboxed `Bash`. According to the README, the division of work is mostly about parallelism and artifact isolation.